**I run operations at an advisory firm, and I'm not an advisor myself. Is the Orion plugin for Claude meant only for the people who sit across from clients?**

No, operations staff are one of the named audiences. Orion describes the plugin as built for advisors, advisory teams and operations staff who want less time assembling information and more time advising. The plugin connects Claude to Orion Connect, Orion's portfolio accounting solution, and Redtail, its CRM. Orion's claim is that advisors and their teams can simply ask Claude, instead of pulling reports, cross-referencing systems and reconstructing context ahead of every client touchpoint.